A finance controller finds several columns labeled revenue in her company's database, and only long-serving staff know which one counts for board reports. She wonders whether a data assistant could learn that. Anthropic's Matillion case study said Matillion planned to expand Maia, its Claude-powered assistant, to capture semantic information from data catalogs, existing pipelines and documentation. The goal was to give Maia domain expertise about each customer's data landscape and business terminology, including which revenue fields are the true source of truth for specific business contexts. This was a plan, and not a shipped feature, when the case study appeared. Julian Wiffen, Matillion's Chief of AI and Data Science, called it "our next challenge" and said, "Anthropic’s models will be key to that."